**Filling in a firewall request form for the Claude Enterprise MCP tunnel stack. It has "inbound" and "outbound" boxes. What goes in each for the traffic to Anthropic?**

Leave the inbound box empty. The tunnel stack, the set of components you deploy to run the tunnel, needs DNS and outbound connections, and no inbound firewall rules.

In the outbound box, list three hostnames, all on TCP port 443:

- `elm.relay.anthropic.com`, from `tunnel-client`
- `maple.relay.anthropic.com`, from `tunnel-client`
- `api.anthropic.com`, from `setup`

Those entries cover the connections to Anthropic only. The stack has other outbound needs that may belong on the form too: `mcp-proxy` reaches your MCP servers, and installs and upgrades reach `us-docker.pkg.dev` or your own registry mirror.